**Agent SDK hooks for blocking and auditing**

Hooks, the callback functions that the Claude Agent SDK runs in response to agent events, serve as both a guard and a recorder. As a guard, a hook can block a dangerous operation before it executes, such as a destructive shell command or unauthorized file access. As a recorder, a hook can log and audit tool calls, which supports compliance, debugging, or analytics.